The EULER plugin for Claude, which is used to manage a partner program, lists 24 tools in the Claude marketplace. Seven of them are its account and partner directory tools:

- `list_accounts`
- `partner_directory_search`
- `partner_directory_manage`
- `partner_directory_profiles`
- `partners`
- `partner_access_diagnosis`
- `partner_artifacts`

These seven come first in EULER's tool list, in the order shown, and the remaining 17 tools follow them.